Both Google Cloud offerings, Claude Models on Google Cloud (Anthropic managed) and Claude Models on Google Cloud (Google managed), support async tools on the Messages API. With async tools, a slow tool call is answered as running and its outcome is sent later. Their model list matches that of the Claude API and Microsoft Foundry (hosted on Anthropic), 14 models in all: Claude Opus 4.8, 5, 5.5 and 5.6; Claude Sonnet 5, 5.5 and 5.6; Claude Haiku 5.5; Claude Fable 5, 5.1 and 5.2; and Claude Mythos 5, 5.1 and 5.2.